**Zoom dashboard QoS scopes**

`dashboard:read:meeting_participant_qos` and `dashboard:read:webinar_participant_qos` are the granular OAuth scopes for getting one participant's QoS (quality of service) from the Zoom dashboard, for a meeting and a webinar respectively. Listing participants' QoS is scoped separately, through `dashboard:read:list_meeting_participants_qos` and `dashboard:read:list_webinar_participants_qos`. The granular scopes reference of the partner-built Zoom plugin, in Anthropic's knowledge-work-plugins repository, lists all four scopes with both an `:admin` and a `:master` suffix.